# How to sync Claude Compliance API activities incrementally

The Claude Compliance API endpoint `GET /v1/compliance/activities` returns a paginated feed of activities for your tenant, meaning your parent organization, or your organization itself if it has no parent. These steps keep a local copy of that feed up to date.

1. **Read oldest first.** The `order` parameter sorts by `created_at`. Its default, `desc`, puts the newest activities first. Set `order` to `asc`, the direction meant for incremental sync.

2. **Pick a page size.** `limit` caps the results per request. It defaults to 100 and accepts values from 1 to 5000.

3. **Follow the cursor.** Take `last_id` from the latest response and send it as `after_id` to get the next page. To step back, send `first_id` as `before_id`. Both cursors move relative to the `order` you chose. Store them as opaque strings and never parse them, because their format may change without notice.

4. **Stop on `has_more`.** A page can contain fewer than `limit` activities while `has_more` is still `true`, so continue until it is `false`.

5. **Re-poll an overlap window.** An activity becomes queryable only after a short asynchronous ingestion delay. A row that arrives late may carry a timestamp your cursor has already passed, and an `asc` sync driven by `after_id` will skip it. If you need at-least-once delivery, periodically query again from an earlier time with `created_at.gte` and drop duplicates by activity `id`.

The time filter used in step 5 is one of four optional fields on the `created_at` object: `gt` (after), `gte` (at or after), `lt` (before) and `lte` (at or before). Each takes an RFC 3339 date-time string.